**Four wrong assumptions about answering tool calls in Claude Managed Agents**

Each assumption below is corrected by Anthropic's reference custom tool loop for Python, which uses the beta sessions API and needs Python 3.11+ and `anthropic` 2.19.0+.

**"Every tool-use event is mine to execute."** Only `agent.custom_tool_use` is run by the client. An `agent.tool_use` (built-in tool) or `agent.mcp_tool_use` (MCP tool) gets at most one action from the loop: an approval prompt, and only while its state is `ask`.

**"Idle means finished."** The stop reason decides:

```python
case "session.status_idle":
    done = event.stop_reason.type != "requires_action"
    if done:
        calls.clear()
case "session.status_running" | "user.message" | "user.define_outcome":
    done = False
```

Under `requires_action` the loop keeps answering calls. Other reasons end the turn and empty the pending calls, and any of the three later events reopens it.

**"A call stays open until I see its result."** When the server closes a subagent's call, the session stream may show nothing but the status of the subagent's thread. The loop therefore deletes all calls with the same `session_thread_id` on `session.thread_status_terminated`, and on `session.thread_status_idle` when the stop reason is not `requires_action`.

**"History comes first, so fetch it first."** An event emitted between the fetch and the subscription would be missed. The loop opens the stream, checks for a terminated session, replays history and only then reads live events. In outline, with `sessions` being the async client's `beta.sessions` and `track` the loop's event handler:

```python
async with await sessions.events.stream(session.id) as stream:
    if (await sessions.retrieve(session.id)).status == "terminated":
        break
    async for event in sessions.events.list(session.id):
        track(event)
    async for event in stream:
        track(event)
```

Send the `user.message` before starting the loop, since it ends at once if the last turn in the history is over.